# Troubleshooting: A Claude Code Rewind Did Not Undo Everything

**Symptom.** You pressed `Esc` twice in Claude Code to rewind to an earlier state, or you asked Claude to undo, and some effect of the session is still there.

**Background.** Rewinding relies on checkpoints, the snapshots that Claude Code takes of the files Claude edits so that you can restore those files. Checkpoints are one of two safety mechanisms. They reverse file changes, while the other mechanism, permissions, governs what Claude can do without asking.

**Cause 1: the action reached a remote system.** Checkpoints cover file changes only. A write to a database, a call to an API or a deployment cannot be checkpointed, so a rewind has nothing to restore for it. The way to control these actions is your permission mode and your permission rules. Review both before giving Claude a task that touches such systems.

**Cause 2: the file is a link.** A restore skips symlinked files and hard-linked files. If the file that stayed changed is one of these, the rewind passed over it.

**Cause 3: you looked for the snapshot in git.** Checkpoints are separate from git. Use the double `Esc` rewind, or ask Claude to undo, to reach them.

**Not a cause: leaving and coming back.** Checkpoints remain available when you resume a conversation, for example with either of these commands:

```text
claude --continue
claude --resume
```

After resuming, you can still rewind the files that Claude edited earlier in that conversation.